Getting a request across to Claude means conveying both the precise task and the kind of response that is wanted. A set of best practices exists for this purpose, and it applies to drafting a new prompt as well as to improving an existing one. That set of practices is called prompt engineering, and it covers the writing side of working with Claude rather than the measurement side.